**Cutting a single JSON object out of surrounding text**

When Claude's reply has one JSON object with prose around it, keep everything from the earliest opening brace through the final closing brace and hand it to `json.loads`. The `+ 1` on the end index keeps the last "}" in the slice.

```python
json_start = response.index("{")
json_end = response.rfind("}")
json.loads(response[json_start : json_end + 1])
```

These Python lines form the body of `extract_json` in the March 3, 2024 Claude Cookbook recipe on "JSON mode". For responses holding several JSON outputs, that recipe turns to tag-based extraction.